Putting a Zoom recording into an Amazon S3 bucket needs two AWS SDK packages: `@aws-sdk/client-s3`, which supplies `S3Client`, and `@aws-sdk/lib-storage`, which supplies the `Upload` class.

```javascript
const { S3Client, PutObjectCommand } = require('@aws-sdk/client-s3');
const { Upload } = require('@aws-sdk/lib-storage');
```

An `Upload` is built with the client and four params, namely `Bucket`, `Key`, a stream as `Body`, and `ContentType: 'video/mp4'`. The code then waits on `await upload.done()`. This is how the `uploadToS3` helper works in the Zoom plugin's Recording & Transcription guide (anthropics/knowledge-work-plugins).